**More actions** on the **Risk detection** page holds the control for stopping checks in self-hosted Claude Managed Agents. Click it and then click **Turn off risk detection**. Risk detection is the feature that reviews agents' recent sessions, and this console action stops its checks. Turning the feature off on the server as well is separate work, done in the settings file after resuming any paused agents that you want to run again.